Smaller healthcare providers have often been overlooked by larger networks, and signing them is a core strategy for the health insurer Curative. What makes the strategy possible is efficiency: Anthropic reported on November 10, 2026 that a contract took about 20 million tokens to complete, around one tenth of what it originally cost. According to CEO Fred Turner, a solo provider receives the same attention as a large hospital system from the agent that negotiates these deals, Curative's Gwen.